**Same meaning, different bytes: determinism in Claude API prompt caching**

Two prompts that read alike to a person can be different prompts to the cache. Claude API prompt caching derives its key from the exact bytes of the rendered prompt up to a `cache_control` breakpoint, a span called the prefix. Code that alters those bytes without anyone noticing is a *silent invalidator*: requests succeed, but the cached prefix goes unused.

One family of invalidators comes from serialization. In Python, `json.dumps(d)` without `sort_keys=True` can emit equal data in a different key order, and iterating over a `set` can yield its members in a different order. Either way the prefix bytes may differ between requests.

```python
# Order is not pinned down
catalog = json.dumps(products)
regions = ", ".join(region_set)

# Deterministic
catalog = json.dumps(products, sort_keys=True)
regions = ", ".join(sorted(region_set))
```

A second family is deterministic but fragments the cache. An f-string that writes a session or user ID into the system prompt creates one prefix per user, so no user benefits from another's entry. Optional sections written as `if flag: system += ...` multiply prefixes: each combination of flags is its own, so three independent flags can produce eight.

```python
system = f"Session {session_id}\n" + STORE_POLICY   # per-session prefix
if holiday_hours:
    system += HOLIDAY_NOTE                          # another variant
```

The repair follows from what the dynamic piece is for. Data that is constant but inconsistently ordered should be made deterministic, as the sorted version above is. Data that truly varies and that Claude needs, such as the holiday note, belongs after the last breakpoint. Data that carries no load, which often describes a session ID, should be removed from the prompt.